**When a previewed event never arrives**

An error or an interrupt can end a model request early while a client is previewing events on `GET /v1/sessions/{session_id}/threads/{thread_id}/stream`, the beta Stream Session Thread Events endpoint for Managed Agents in the Claude API. In that case no final event follows the deltas that `event_deltas[]` turned on, so a client waiting only for the final event would never see it. The preview is instead closed by the request's terminal event, `span.model_request_end`.